**I'd like a Claude Code skill that digs through my codebase on a topic without cluttering my chat. What would that file look like?**

Put this in the skill's `SKILL.md` file:

```yaml
---
name: deep-research
description: Research a topic thoroughly
context: fork
agent: Explore
---

Research $ARGUMENTS thoroughly:

1. Find relevant files using Glob and Grep
2. Read and analyze the code
3. Summarize findings with specific file references
```

The line `context: fork` makes Claude Code run the skill in a separate subagent, and `agent: Explore` picks the built-in Explore agent, whose tools are optimized for exploring a codebase. Everything below the frontmatter becomes the task that the subagent carries out. Because that subagent doesn't see your conversation history, the numbered steps have to make sense on their own.